**Signals and clocks: knowing when a Claude data setting has taken hold**

Data settings around Enterprise Frontier Safeguards (EFS, in beta) don't apply instantly, and their waits are of different kinds. Three cases show how to write a sound check.

*Watch for a signal: customer-owned storage.* Suppose a new workspace, or one without a bucket, is set to write to a bucket in your cloud account at 14:00. Ten minutes is the usual limit, with no guarantee. If the first new object lands at 14:17, hold off until 14:27, because the rule is 10 more minutes from that arrival.

*Allow a fixed window: a customer-managed key.* This key, also called CMEK, sits in your own key management service and encrypts your data in place of the Anthropic-managed key used when you attach none. Attached at 14:00 to a workspace that is already serving traffic, it may need until 14:00 the next day. Do your thinking beforehand, since the attachment is permanent and disables some features.

*Track two clocks: Access Transparency.* This feature records access to your data by Anthropic personnel, within what it covers. Turned on at 14:00, it starts recording by 16:00, that is, within 2 hours. The second clock runs per event and starts at the access itself: the event shows up in your Activity Feed within 2 business days of it. An access on a Friday could thus surface early the following week. On Claude Platform, no amount of waiting produces an event for data in customer-owned storage, since Access Transparency has no record for it.